What a Bash command printed, stdout and stderr interleaved, is stored in the `output` attribute of Claude Code's `tool.output` span event (beta OpenTelemetry tracing). MCP, WebFetch and WebSearch results go there too, as newline-joined text blocks where a placeholder like `[image]` stands in for an image or document. File text from Read goes in `content`. Those need only `OTEL_LOG_TOOL_CONTENT=1`. Adding `OTEL_LOG_TOOL_DETAILS` unlocks the rest: the text Write was asked to write (`content`), the patch Edit applied (`diff`), the target path (`file_path`) and the Bash command string (`bash_command`).